When users complain or monitoring alerts fire, developers typically open a profiler such as Chrome DevTools, New Relic or Datadog to learn where the application is spending time. The work that follows consists of reading flame graphs, locating CPU hotspots and relating the slow functions to business logic. Anthropic gives this description of the usual starting point for optimization in its October 2025 article "Optimize code performance quickly."